A logistics company is moving its route-planning agent to a new runtime setup. The developer wants the old one frozen so that nobody edits it, but several long planning jobs are still running on it and must finish. Her current workaround is a chat message asking colleagues not to touch anything.

Claude Managed Agents has an operation for this: archiving. An environment is the configuration object that a session, one run of an agent, references by ID. Once archived, the environment is read-only, and the sessions that already use it carry on. In the Java SDK the call is under the `beta()` namespace:

```java
client.beta().environments().archive(environment.id());
```

Deletion would not fit here. `client.beta().environments().delete(...)` works only when no session references the environment, and her planning jobs still do.